Knowing which problems to try on the next model release is why Ramp pays attention to where current models break. The tasks at that limit become the ones Ramp would want its people to attempt once a newer Fable or another release arrives, so really understanding the limit matters a great deal. This argument came from Rahul Sengottuvelu, Chief Technology Officer at Ramp, in his conversation with Claude Code creator Boris Cherny for the series Office Hours.